# Design note: moving a mixed fleet of Claude Desktop to Console sign-in

**Goal.** Everyone signs in to Claude Desktop with Claude Console. This is done by moving the app to a third-party (3P) deployment.

**Delivery.** The keys belong in the Claude Desktop policy. Macs receive it through MDM, using a tool such as Jamf or Kandji and the preference domain `com.anthropic.claudefordesktop`; for this change it must be a machine profile. Windows computers receive it as group policy in the registry at `SOFTWARE\Policies\Claude`, under `HKLM`. Linux uses a policy file. The same mechanism can enable or disable the Claude Code feature, and on macOS and Windows it can control auto-updates.

**Keys.** These apply on Claude Desktop v4.16336.0 or later.

| Key | Value | Note |
| :- | :- | :- |
| `inferenceProvider` | `anthropic` | |
| `deploymentMode` | `3p` | Earlier versions ignore it. |
| `disableDeploymentModeChooser` | `true` | Set it while any device runs an earlier version. |

An existing `forceLoginMethod` value of `"console"` in Claude Code's managed settings can stay.

**What users will see.** The change takes hold when the app next launches. Sign-in goes through Claude Console, and the app can't be switched to a claude.ai account. Sessions that were started with a claude.ai account are no longer listed in the Code tab.

**Open risk.** The deployment doesn't pin a particular Console organization. A user can pick any of them, a personal one included, and Claude Code's `forceLoginOrgUUID` doesn't prevent it. Narrowing the choice requires keeping each device on its managed profile.